Both documented causes of `model_request_failed_error` are stops on the primary thread of a Claude Managed Agents (beta) session with async tools. Each is an `exhausted` error from a model request, that is, a `session.error` event whose `retry_status` has the type `exhausted`. At that kind of stop on the primary thread, new calls can run and your next message leaves the agent's scripts open. To end the scripts, interrupt the agent.